**Q: Can I kick off a Claude Code agent team and just walk away until it's done?**

Leaving a team unattended for too long increases the risk of wasted effort, so plan to stay involved. An agent team is a lead session plus teammates, which are independent Claude Code instances. The feature is experimental and is disabled unless you set `CLAUDE_CODE_EXPERIMENTAL_AGENT_TEAMS=1`.

While the team runs, do three things. Check in on the teammates' progress, redirect any approach that isn't working, and synthesize findings as they come in. You can talk to any teammate directly without going through the lead, which gives you a way to correct one teammate's course yourself.